A draft announcement for a puzzle-hunt solving bot quotes the score from the eval run that won its cheaper Claude API configuration the job. No fresh runs have been done yet.

That score comes from the selection round, and an eval-driven cost search still owes a confirm: fresh runs of the identical configuration, judged against criteria registered in advance. The confirm can overturn a clean-looking pick. In one measured migration on a frontier-hard eval, the winner scored 11 of 20 when it was selected, then 11, 6 and 11 across three fresh confirm runs with nothing changed. That spread failed the confirm's pre-registered stability clause, so the headline had to carry the confirm's number instead of the selection round's.

The bot's developer should write down the confirm criteria, including stability, run the fresh repeats on the bot's own eval, and announce whatever those runs show.